**Glossary: terms in OpenTelemetry export from the Claude API**

**API span.** A record that the Claude API emits for each model request and each tool use that it runs. In your observability platform, the filter `service.name` = `claude-platform` finds these spans.

**Destination.** A configuration that tells the API your observability platform's OTLP endpoint and how to authenticate with it. Without one, you don't receive API spans.

**Coverage.** The set of workspaces whose spans a destination receives. Routing depends on the workspace where a Messages API request or Managed Agents session runs: the API delivers the spans to every enabled destination whose coverage includes that workspace. Two enabled destinations that cover the same workspace therefore both receive its spans.

**All.** A value of the **Workspaces** setting that means every workspace in the organization. It includes the Default Workspace and any workspace created later.

**All except.** The same as **All**, minus the workspaces that you pick, so workspaces created later are still included.

**Selected.** The narrowest value: the destination covers the workspaces that you pick and no others. For both **Selected** and **All except**, a search box appears under the options, and you choose the workspaces there.

**`traceparent` header.** The W3C header from which the API reads a request's trace context. By default, API spans sit in traces of their own. When a request carries your application's trace context in this header, they nest under your spans.

**Sampled flag.** A flag inside `traceparent`. When it is off, the API emits neither the request's span nor the spans beneath it.